# Reading and extending a session in Claude Managed Agents

Claude Managed Agents, a beta feature that uses the `managed-agents-2026-04-01` header, communicates through events. A session is the stateful resource that holds an agent's conversation, and its events record both what the application sent and what the agent did. Two operations in this model are reading that record back and adding system-level context to it.

The Python SDK reads the complete history with `client.beta.sessions.events.list`. The response holds the events in `data`, and each one carries fields such as `type` and `processed_at`.

```python
events = client.beta.sessions.events.list(session.id)
for event in events.data:
    print(f"[{event.type}] {event.processed_at}")
```

A narrower view comes from the `types` filter. Passing `types=["agent.tool_use", "agent.tool_result"]` to the same call returns only events of those two kinds.

Writing in the other direction, an application can send a `system.message` event when the agent's model supports it. The event carries privileged system-level context, which takes effect for the accompanying turn and stays in force for every turn after it. The server stores the content by appending it to the session's system context as a turn with `role: "system"`.

Appending is different from overwriting. The top-level system prompt comes from the `system` field on the agent definition, spelled `System` in C# and Go and `system_` in Ruby, and a `system.message` leaves that prompt in place. An agent that has received such an event therefore works with its original prompt plus the added context.